A travel-planning app in PHP is supposed to show Claude's itinerary as it is written. The developer already uses `$client->messages->createStream(...)` with a `foreach` loop, yet nothing happens for a while and then all the events appear in a single burst at the end.

That symptom points to a buffering HTTP client. Streaming in the Anthropic PHP SDK depends on a client that returns the response body incrementally. With one that buffers, the loop yields every event together when the response completes.

Two fixes exist. The first is installing Guzzle, which the SDK configures for streaming automatically when it is the discovered PSR-18 client (PSR-18 is the PHP HTTP client standard that the SDK uses):

```bash
composer require "anthropic-ai/sdk" "guzzlehttp/guzzle:^7"
```

The second is supplying a streaming-capable PSR-18 client of her own through the `streamingTransporter` request option.